**Q: We don't run an identity provider or SSO in Claude. I assume that rules us out for auto-connect?**

It doesn't, at least on the Claude side. To enable Claude auto-connect, an admin picks Claude as the identity source for a connector, and Claude itself needs no identity provider or single sign-on for that. The setting is made one supported connector at a time, so each app you want covered gets its own choice. The limit to keep in mind is that every connected app can impose its own requirements, and auto-connect is subject to them. Check what a given app demands before you assume it will work for your Team or Enterprise organization.